`messages.countTokens` authorizes `POST /v1/messages/count_tokens` on Claude Models on Google Cloud (Anthropic managed), and it is distinct from `messages.create`, which authorizes `POST /v1/messages`. The first counts tokens and the second sends a message. Among the predefined IAM roles, `roles/claude.admin` and `roles/claude.user` include both permissions, while `roles/claude.viewer` includes neither of them.